**Thinking disappears when falling back to Claude Opus 4.8**

*I never set `thinking` on my requests. After a refusal, my retry on Claude Opus 4.8 doesn't think at all. Can I just add the field to the retry?*

Claude Opus 4.8 runs without thinking when the request has no `thinking` field, so that part is expected. Adding the field only on the retry is a problem if you're redeeming fallback credit, because the change fails the credit token's match. Put the setting on the first request as well, so that both carry it:

```json
"thinking": {"type": "adaptive"}
```

With adaptive thinking present on the original request and on the retry, Claude Opus 4.8 keeps thinking and this field no longer breaks the match.